**When is it safe to parse the JSON from Claude structured outputs?**

*I gave the Claude API a JSON schema, so I call `json.loads` on every response. Is that fine?*

No. Look at the response's `stop_reason` first, which is the field that says why Claude stopped generating. For JSON outputs, parse only when it is `end_turn`. For a strict tool (one defined with `strict: true`), read its input only when it is `tool_use`. Any other stop reason means the output might not match your schema. In Python, with `response` returned by `client.messages.create`:

```python
if response.stop_reason == "end_turn":
    texts = [block.text for block in response.content if block.type == "text"]
    data = json.loads(texts[-1])
else:
    print(f"No usable output: {response.stop_reason}")
```